**Configuration review: a support agent on Claude Managed Agents**

The agent under review runs on Claude Managed Agents (beta) in a cloud sandbox. It reads customer tickets, which are untrusted input, and drafts replies. The submitted settings are summarized here.

| Item | Submitted |
| --- | --- |
| Tool that changes order records | `permission_policy` is `always_allow` |
| Vault environment variable credential | `networking` is not `limited` |
| Session `budget` amount | "5" |
| Application's Claude API key | Not scoped to one workspace |

**Comment 1: the record-changing tool.** An agent that reads untrusted input should have no `always_allow` tool that changes records, writes files, or runs commands. Most tools should use `auto`, but ticket text relayed from a customer should not be enough to run this one. Switch it to `always_ask`, which is also the right value whenever a change outside the sandbox cannot be undone.

**Comment 2: the credential.** Keeping the key in a vault is correct. Set the credential's `networking` (C# and Go: `Networking`) to `limited` and name only the hosts that the key is for. Also confirm that `injection_location` is request headers only; the field is `injectionLocation` in Java and PHP and `InjectionLocation` in C# and Go.

**Comment 3: the budget.** Budget amounts are in cents, so "5" is five cents. If a run is expected to cost about $5, the amount is "500". Put a cap on each deployment as well as each session.

**Comment 4: authentication.** Prefer a Workload Identity Federation rule enabled in just one workspace. If that is not possible, replace the key with one scoped to a single workspace.